Each Friday afternoon, someone at a community radio station has to remember to press a button so that an agent assembles the weekend's playlist notes. When that volunteer is away, the notes do not appear. The station's one developer has thought about renting a small server whose only task would be to trigger the run.

A scheduled deployment in Claude Managed Agents removes both the button and the trigger server. It runs an agent on a cron schedule, the familiar format for describing recurring times, and the agent then starts sessions by itself. The developer sets up a scheduled deployment for the playlist agent with a schedule that falls on Friday afternoons, and a session begins each week whether or not a volunteer is at the desk.